**My Claude Managed Agents client re-ran yesterday's finished tools while catching up on history. I start work after every replayed event. Is that the bug?**

Yes. Early in a replay, a call looks open because its result comes later in the history. Anthropic's TypeScript reference loop therefore calls `updateTasks()`, the function that starts and aborts work, only once after the full replay, then after each streamed event:

```typescript
for await (const event of sessions.events.list(session.id)) track(event);
updateTasks();
```

`track` records call state, so work begins from the final replayed picture. The `tasks` map of started work also survives a reconnect without being cleared. A step that is still needed and already has a task is skipped instead of launched a second time:

```typescript
if (tasks.has(key)) continue;
```